**Q: I assume the Historical Financials tab in a datapack-builder workbook stops at EBITDA. Right?**

No, it runs all the way down to net income. In the datapack-builder skill from Anthropic's Investment Banking plugin, Tab 2 (Historical Financials) is the income statement, and its purpose is the complete profit and loss history. Claude is told to begin with revenue broken down by segment or product line, followed by cost of goods sold or cost of revenue, then gross profit and gross margin %. Operating expenses are detailed as S&M, R&D and G&A (sales and marketing, research and development, general and administrative). EBITDA and Adjusted EBITDA come next, then the below-the-line items of D&A (depreciation and amortization), interest and taxes, and finally net income.